**Can someone show me a well-written prompt for a weekly marketing readout that Claude runs automatically?**

This example is a Claude scheduled task named Monday channel readout, set to run every Monday at 8:00 AM:

```
Compare last week’s email, paid, and organic numbers in HubSpot and Amplitude with the week before, using metric-definitions.md in the Marketing folder in Drive. Make slides for the growth meeting, label each number with the report it came from, and say what the data can’t explain. Do not post or send anything.
```

It draws on HubSpot, Amplitude, and Google Drive through connectors, which give Claude access to those tools. Swap the folder and file names for ones Claude can open through your connectors, and check the numbers against the reports before you present the slides.